**A user hits Stop while Claude has an async tool call running a data export. What's the full checklist for my app?**

There are two jobs, and neither one covers the other. First, stop the export in your own code. Second, close the call in `messages` with a `failed` result, unless you can still send the export's real outcome. The same checklist applies when your process shuts down mid-call.

People often expect the `failed` result to act as a kill switch. On the Claude API it stops nothing: it only tells Claude that the async tool call has ended. If you send it and skip the first job, the export keeps running even though Claude has been told that the call is over.